**I set `strictKnownMarketplaces` to `[]`, so no plugins can reach Claude Code anymore, correct?**

Not completely. The empty allowlist in managed settings shuts out every marketplace source, the official marketplace included. It doesn't reach plugins synced from claude.ai, because Claude Code downloads those from each user's account and not from a marketplace.

You have two ways to stop synced plugins. Turning off your organization's **Plugins and skills** setting on claude.ai stops them. If you want that setting left on, stop them in terminal sessions by setting `syncClaudeAiPlugins` to `false` in managed settings, a key that requires Claude Code v2.1.273 or later:

```json
{
  "strictKnownMarketplaces": [],
  "syncClaudeAiPlugins": false
}
```